**Keeping text hierarchy clear inside a Claude conversation**

Text in an embedded interface needs to show what matters most without becoming noisy. For an MCP App running in Claude, the recommended way to get there is restraint: only regular and emphasized weights, and only three sizes. A results card, for example, would set its title as a heading, its main content as body text and its small labels as captions. Those three sizes and two weights make up the typography scale in the MCP App design guidelines.